Consignment forms arrive at an antiques auction house in many designs. The developer of its intake tool has been recording by hand where each blank, checkbox and signature line sits, and every new design means starting over.

Since PDF pages can be rendered as images, an Agent Skill (a directory of `SKILL.md` instructions and scripts) can have Claude look at them. Claude's vision capabilities help analyze layouts and structures. The instructions first convert the document:

```bash
python scripts/pdf_to_images.py form.pdf
```

They then tell Claude to analyze each page image and identify the form fields. Claude can see the locations and types of the fields visually.

One piece of work stays with the developer: in this example, the Skill's author has to write `pdf_to_images.py` and bundle it under `scripts/`.